**Worked example: roles and unified Claude in a Claude Enterprise organization**

Unified Claude joins chat and Claude Cowork, so members on web, desktop, and mobile stop picking one or the other. Anthropic's Claude changelog gives October 23 as the date since which it has been generally available. Anthropic later made it default-on for eligible existing Claude Enterprise organizations whose admins hadn't turned it on or off.

Suppose an eligible existing Enterprise organization has made no organization-wide choice about unified Claude. It has two custom roles, called Analysts and Contractors in this example. Contractors has unified Claude turned off, and Analysts does not.

**On the day the default changed.** The organization met the conditions, so unified Claude was turned on for it. A member in Analysts no longer chose between chat and Claude Cowork, whether on the web, the desktop, or a mobile device. Contractors was treated differently: custom roles with unified Claude turned off did not get it when the default changed.

**If the admin wants to exclude one more role.** Claude Enterprise admins can turn unified Claude off for a role, so the admin can turn it off for Analysts as well.

**If the admin wants it off everywhere.** Admins can also turn unified Claude off for the organization as a whole.

The example shows both levels of admin control, the role and the organization, along with the exception that applied to custom roles that had unified Claude turned off.